**`read:org_audit`: one scope for both Security posture reads**

`read:org_audit` is enough on its own when a Compliance Access Key is used to compare stored Security posture events with current results in the Compliance API. It grants access to the Security posture endpoint and to the Activity Feed. The alternative is a pair of scopes on the key: `read:compliance_org_data` for the endpoint and `read:compliance_activities` for the feed. In both arrangements, the key has to cover the organization being checked.